`chat_delete_remote_sessions_unconfirmed` is an error code that the Claude API's Delete chat compliance endpoint, `DELETE /v1/compliance/apps/chats/{claude_chat_id}`, returns with a 503 status when it cannot confirm that the chat's remote sessions were deleted. A request that fails this way can be retried. The failed attempt leaves the chat unchanged, so the caller can send the same DELETE request again. A retry that succeeds deletes the chat permanently.